**Shading studies pile up in a solar quote**

A solar installer's quoting agent on the Claude Messages API runs roof-shading studies as async tools, whose calls can return results later, and makes many quick price lookups as ordinary calls. It uses context editing with `clear_tool_uses_20250919` to keep the prompt small. Late in a session, nearly every lookup brings a prompt cache miss.

Context editing works with async tools, but `clear_tool_uses_20250919` leaves every async call and all its results in place, even after the call has ended. The shading results can therefore hold the prompt above an `input_tokens` trigger, which is the default kind. Each new ordinary result can then cause an older one to be cleared, and every clearing invalidates the cache.

Setting `clear_at_least` makes the edit clear in larger batches, so the cache is invalidated less often.